**Lab: turn a spreadsheet request into a report request**

*Starting point.* This Python SDK call asks Claude to build a workbook with the Excel Agent Skill, one of Anthropic's pre-built Skills for the Messages API. The variable `client` is an SDK client created earlier.

```python
response = client.messages.create(
    model="claude-opus-5-6",
    max_tokens=16000,
    container={
        "skills": [{"type": "anthropic", "skill_id": "xlsx", "version": "latest"}]
    },
    messages=[
        {
            "role": "user",
            "content": "Create a quarterly sales tracking spreadsheet with sample data",
        }
    ],
    tools=[{"type": "code_execution_20260521", "name": "code_execution"}],
)
```

*Task 1.* A manager now wants a two-page Word report on renewable energy. Which lines change?

*Answer.* Two values change. Set `skill_id` to `"docx"`, and replace the message content with "Write a 2-page report on the benefits of renewable energy". The model, the `max_tokens` of 16000, the single-entry `skills` list, the one user message and the `tools` line keep their form, since Anthropic's example requests for all four formats share this shape.

*Task 2.* Name the identifiers for the two remaining formats.

*Answer.* A slide deck uses `pptx`, and a PDF such as an invoice template uses `pdf`. Again the prompt is the only other edit.

*Task 3.* Add a line that gives a brief view of the response before any further parsing.

*Answer.* Print the stop reason together with the count of content blocks:

```python
print(f"stop_reason={response.stop_reason}, blocks={len(response.content)}")
```